**`present_venue_map`, `present_hold` and `present_event_pacing`**

These three presentation functions are added by the entertainment example (ACME Tickets) in anthropics/commerce-agents. `present_venue_map`, in `api/venue_map.py`, shows the room's tiers with live prices and counts. `present_hold`, in `api/hold_view.py`, shows the held lines and the countdown. `present_event_pacing`, in `api/event_pacing.py`, shows sell-through per tier against the comparable baseline, along with hold buckets and waitlist depth.